**Attaching an explanation to a rejection**

Rejecting a waiting tool call in Claude Managed Agents, a beta feature, stops the tool from running and sends the agent a tool result that reports the rejection. You can add your own words to that result. If the agent was about to file an issue in the wrong place, the text might be "Do not create issues in the production project. Use the staging project." Put it in the `user.tool_confirmation` event's `deny_message` field, which Java and PHP call `denyMessage` and C# and Go call `DenyMessage`.